**`scheduled_time` listeners**

`scheduled_time` is the event type for time-based listeners, such as daily summaries or weekly reports, in the email-agent demo of Anthropic's claude-agent-sdk-demos repository. The handler receives a timestamp object instead of an email. The cron schedule is not part of the listener file and must be configured separately in the scheduler.

```typescript
export const config: ListenerConfig = {
  id: "daily_summary",
  name: "Daily Email Summary",
  enabled: true,
  event: "scheduled_time"
};

export async function handler(
  data: { timestamp: Date },
  context: ListenerContext
): Promise<void> {
  await context.notify("Good morning! Your daily summary...");
}
```